**`--hook-timeout` changes the shutdown numbers**

`--hook-timeout` limits how long a `spawn-runner` hook may run on the Claude Code self-hosted runner orchestrator, and changing it means scaling two shutdown values. Set `--shutdown-drain-sec` (Claude Code v2.1.299 or later), the time running hooks get after `SIGTERM`, to at least `--hook-timeout` plus 10 seconds, so a hook that started right before the signal can still finish. Then set the process supervisor's stop timeout to at least `--shutdown-drain-sec` plus 15 seconds. The orchestrator logs that stop-timeout figure at startup on the line containing `shutdown drain:`. Self-hosted environments are a public beta on Team and Enterprise plans.